Before assigning outside material, a community college instructor likes to know who made it and why. He is considering lessons on AI use from Anthropic and wonders whether the company treats teaching as a real job or as an afterthought.

Anthropic addressed this in its August 20, 2026 post introducing Claude Academy, its set of educational tools for learning to use AI. The company said that millions of people visit Anthropic.com every month to learn how to use AI, and it called this a tremendous responsibility. It also said it has a team of educators dedicated to creating educational materials about how to use AI "safely, effectively, and with intention." In the same post, Anthropic stated that AI instruction should increase agency and empower learners to expand their capabilities. These are Anthropic's own descriptions of its audience and its staff.